Share of voice, mention rate, citation rate and average position can all be analyzed from Claude by authorized users who want to know how a brand appears across AI answer engines. Trends, prompts, sources, attributes and competitor benchmarks are open to analysis as well. Together these items make up the analytics capability of the AthenaHQ plugin in the Claude marketplace.